Pinning a Claude Managed Agents session to one agent version takes more than the plain ID string that `OfString` accepts. The Go SDK offers a typed form carrying the agent's ID together with its version, passed to the beta `client.Beta.Sessions.New`:

```go
session, err := client.Beta.Sessions.New(ctx, anthropic.BetaSessionNewParams{
    Agent: anthropic.BetaSessionNewParamsAgentUnion{
        OfBetaManagedAgentsAgent: &anthropic.BetaManagedAgentsAgentParams{
            ID:      agent.ID,
            Version: anthropic.Int(agent.Version),
        },
    },
    EnvironmentID: environment.ID,
})
```

That typed form is named `OfBetaManagedAgentsAgent`. Projects on Go SDK 2.16.0 or an older release use the plural name `OfBetaManagedAgentsAgents` for it.